Bold Security is one of the available integrations built on the Claude Compliance API, which lets security and compliance platforms monitor Claude activity for Claude Enterprise plans and Claude Platform customers. Its purpose is to prevent sensitive data from being misused by users or by AI agents. Bold Security delivers this protection in real time, directly on the endpoint, and it has a setup guide for connecting the integration.